**Decision guide: what to pass to `add_tools()` on an Anthropic Python SDK tool runner**

`runner.add_tools()` introduces a tool during a `client.beta.messages.tool_runner()` run and needs `betas=["inline-tools-2026-09-15"]`. It accepts function tools and raw tool definitions, and it sends the whole definition to the model in both cases. The right input depends on who executes the tool.

**Your Python code runs it.** Pass a function tool, meaning a function decorated with `@beta_tool`. It is callable starting with the request that carries its definition. When the name is already in use, the new function takes over at once, so a call already present in the message you're handling runs the replacement.

**The API runs it.** Pass a raw definition of a server tool:

```py
runner.add_tools({"type": "web_search_20250305", "name": "web_search"})
```

The runner never executes a raw definition: a call to it gets a "not found" error result and a warning. A function tool with the same name stops being run immediately.

**It comes from an MCP server.** An `mcp_toolset` definition also needs its server listed in `mcp_servers`, and `add_tools()` leaves that param untouched.

**It is a browser or computer toolset.** Supply it when you create the runner. Runnable toolsets can't be added or removed mid-run. `add_tools()` also doesn't take a raw definition of a toolset the runner has, or a tool named like one of its toolsets.

**You already append `tool_addition` or `tool_removal` blocks for this tool.** Stay with those blocks, or switch fully to `add_tools()` and `remove_tools()`. A single tool should not be managed both ways.